**Replay has two jobs when async tools use a message thread**

Replay, on the Claude Messages API message threads beta (`message-threads-2026-08-12`), means sending your own copy of the conversation in a new create request. Its first job is recovery: a continue request carrying an async result returned 404 `thread_not_found`. Its second job is editing. After a response that you leave out, the async tools procedure has you change the last `user` message you sent. A later request on the same thread can't do that, so you modify your copy and replay it.